**Q: I want to show a spinner, hide it at the end, and tell failures apart from cancellations. Which lifecycle hooks does a stream in the Anthropic TypeScript SDK give me?**

Four events on `MessageStream`, the object that `anthropic.messages.stream()` returns, cover this. `connect` is the first event, fired when the connection with the Anthropic API is established. `end` is the last event in the stream. `error` fires when an error is encountered while streaming, and its listener receives an `AnthropicError`. `abort` fires when the stream receives a signal to abort, and its listener receives an `APIUserAbortError`.

```ts
stream.on('connect', () => console.log('connected'));
stream.on('error', (error) => console.error('failed', error)); // AnthropicError
stream.on('abort', (error) => console.log('cancelled', error)); // APIUserAbortError
stream.on('end', () => console.log('finished'));
```